A designer of a customer-service tool wants a "throw away" button with an undo. The backend engineer must find calls to open one email, change it, bin it and bring it back.

The Zoom Mail API covers each step. The Mail reference in the partner-built Zoom plugin for Claude (`references/mail.md`, `rest-api` skill, repository `anthropics/knowledge-work-plugins`) lists these single-message operations:

```
GET    /emails/mailboxes/{email}/messages/{messageId}          get_email
DELETE /emails/mailboxes/{email}/messages/{messageId}          delete_email
POST   /emails/mailboxes/{email}/messages/{messageId}/modify   update_email
POST   /emails/mailboxes/{email}/messages/{messageId}/trash    trash_email
POST   /emails/mailboxes/{email}/messages/{messageId}/untrash  untrash_email
```

`trash_email` moves the specified email to the TRASH folder, and `untrash_email` moves it out of TRASH, so that pair fits the button and its undo. `delete_email` is a separate operation that deletes an existing email. Updating a message is a POST to the `/modify` sub-path.